A front-end developer is designing the chat window for a catering app. Her mock-up assumes that a reply asking for a lookup contains nothing but the lookup request, and she wants to see a real reply before committing to the layout.

The single-tool weather example in the Claude Cookbook notebook "Extended thinking with tool use" provides one. It called Claude Sonnet 5.5 (`claude-sonnet-5-5`) through the Anthropic Python SDK with `thinking={"type": "adaptive", "display": "summarized"}` and `output_config={"effort": "xhigh"}`, asking whether to move an outdoor Paris dinner indoors. The initial response had stop reason `tool_use` and three content blocks in this order:

1. A `thinking` block with a signature.
2. A `text` block explaining what Claude would check.
3. A `tool_use` block for `weather` with input `{'location': 'Paris, France'}`.

Her layout should not count on the thinking block every time. Adaptive thinking may skip thinking on easy requests at lower effort.